A freelancer is adding record, pause, resume and stop buttons to a Windows app for music lessons and needs to know which calls sit behind them. In the Zoom Video SDK for Windows, they belong to `IZoomVideoSDKRecordingHelper`, the interface that controls cloud recording. The Zoom plugin's example obtains it from the SDK object with `getRecordingHelper()`.

Five methods return `ZoomVideoSDKErrors`: `canStartRecording()` checks whether recording can start, and `startCloudRecording()`, `stopCloudRecording()`, `pauseCloudRecording()` and `resumeCloudRecording()` perform the actions their names describe. The sixth, `getCloudRecordingStatus()`, returns the current `RecordingStatus` instead of an error code. The example compares each error result with the success value:

```cpp
ZoomVideoSDKErrors err = m_recordingHelper->pauseCloudRecording();
if (err == ZoomVideoSDKErrors_Success) {
    std::cout << "Recording paused" << std::endl;
}
```

Each button can follow that pattern, and a status label can read `getCloudRecordingStatus()`.